`ant messages create` sends a Claude request to Amazon Bedrock's `bedrock-runtime` endpoint when `ANTHROPIC_BEDROCK_REGION` is set, and it authenticates with the bearer token in `AWS_BEARER_TOKEN_BEDROCK` if that variable is present.

```bash
AWS_BEARER_TOKEN_BEDROCK="your-bearer-token" \
  ANTHROPIC_BEDROCK_REGION=us-west-2 \
  ant messages create \
    --model us.anthropic.claude-opus-5-6 \
    --max-tokens 1024 \
    --message '{role: user, content: "Hello!"}'
```

Leave these unset, since they can route the request elsewhere: `ANTHROPIC_API_KEY`, `ANTHROPIC_AUTH_TOKEN`, an `ant` profile, Workload Identity Federation variables and other cloud platforms' settings. Models numbered 4.6 or lower need `anthropic_version` set to `bedrock-2023-05-31` in a request body on stdin. Claude Opus 5.6 is a Covered Model with a data retention requirement to meet first.